An API key identifies the caller in the Claude API's example request for looking up a single Workspace member. That example, written for the beta Get Workspace Member endpoint (`GET /v1/organizations/workspaces/{workspace_id}/members/{user_id}`), sends the key as a bearer token. In curl, the header that does this is passed as follows:

```bash
-H "Authorization: Bearer $ANTHROPIC_API_KEY"
```